Step 4 of the clinical-note-extract skill, titled "Review output", has a two-part goal. First it presents the extraction in a form that a clinical reviewer can verify line by line in seconds, and then it hands off the structured JSON. The skill belongs to the healthcare plugin in Anthropic's GitHub repository anthropics/healthcare, and it extracts a schema of requested variables from clinical notes, returning one record per note.